Marcus had serif type and blue bubbles working in the Claude Desktop app's Code tab. After he installed a teammate's color mod, the bubbles vanished, though his own files were untouched.

Claude Code mods are plugins, and any of them can set the session's theme through `$.theme.set`. Each call replaces the whole theme. A message style disappears if any mod in the session calls `$.theme.clear()`, or calls `$.theme.set` without that `style`.

The repair has two parts. In his own mod, Marcus passes everything in a single call, so colors and style travel together:

```javascript
await $.theme.set({ colors: theme, style })
```

Here `theme` holds his colors and `style` his message look. He then turns off any other mod that sets a theme, including the teammate's. Message styles require Claude Code v2.1.329 or later in the Code tab; earlier versions reject a call that includes `style`.